A developer at a greenhouse automation company has created a Keycloak user for an irrigation agent in self-hosted Claude Managed Agents. Nothing yet ties that user to the agent whose workload authorization grants will arrive.

The tie is made on the user's **Identity provider links** tab. She links the deployment's provider, enters the agent ID as **Username**, and enters the grant's `sub` as **User ID**.

The `sub` is assembled from three parts in order:

1. The deployment's issuer URL, with `wimse` in place of `https`.
2. The text `/issuers/default/agent/`.
3. The agent ID.

When the operator gives a tenant ID for the agent, that ID takes the place of `default`. If the `sub` later changes, grants fail until the link is updated.